An auto parts distributor receives orders by fax through Zoom Phone. Its developer is building a small inbox in which clerks open one entry, save the attached document, mark the entry as read and remove it when finished.

Four Zoom Phone API operations act on a single fax log, identified by `faxLogId`:

```
GET    /phone/fax/logs/{faxLogId}                 GetFaxLogDetails
PATCH  /phone/fax/logs/{faxLogId}                 UpdateFaxLogReadStatus
DELETE /phone/fax/logs/{faxLogId}                 DeleteFaxLog
GET    /phone/fax/logs/{faxLogId}/file/{fileId}   Downloadfaxfile
```

GET on the log returns its details, PATCH updates its read status and DELETE removes it. The document itself is fetched from the longer path, which needs both the `faxLogId` and a `fileId`. These methods, paths and operation IDs appear under the Fax tag in `skills/rest-api/references/phone.md`, part of the partner-built Zoom plugin in the anthropics/knowledge-work-plugins repository, which mirrors Zoom's API Hub OpenAPI document for Phone.